The "Creating Learning Materials" exercise in Claude Academy's AI Fluency for Educators course asks educators to create one or more of four materials with an AI assistant. The options are a lecture slide deck, a study/revision guide, an interactive in-class exercise, and a knowledge check quiz. Every option follows the same three stages: setting up the task, creating and refining, and a final check.